# How to check and connect integrations in the ai-governance-legal plugin

The ai-governance-legal plugin, in Anthropic's claude-for-legal GitHub repository, uses a skill called cold-start-interview to onboard a new team. Early in that interview the skill checks three kinds of connectors: document storage (Google Drive, SharePoint, Box), scheduled-tasks and Slack. All three are optional. Core features run with file access alone, and a feature whose connector is missing falls back to a manual step instead of failing silently.

**1. Read the status report.** The skill tells Claude to give each connector one of three marks:

- ✓ connected, reported only after a test call such as a simple MCP list or search returned successfully
- ⚪ "configured but not verified", with a one-line how-to, when the connection can't be probed
- ✗ "not found", with the manual fallback and instructions for connecting

An entry in `.mcp.json` only makes a connector available. It counts as connected when it responds, so configuration alone never earns a ✓.

**2. Connect what is missing.** For Google Drive in Claude Cowork, go to Settings → Connectors → Add → Google Drive → sign in. In Claude Code, add the Drive MCP to your config or use `/mcp`. Without Drive you paste policies and assessments yourself. With it, the policy-monitor skill can crawl your AI impact assessment (AIA) folder automatically.

**3. Re-check after onboarding.** If you add a connector later, run:

```
/ai-governance-legal:cold-start-interview --check-integrations
```

**4. Find the record.** After the check during the interview, the skill has Claude write `## Who's using this` and `## Available integrations` sections into the plugin config and merge the work-product-header logic, which sets the label at the top of each output, into the existing `## Outputs` section.